The error code `agent_model_required` comes back with status 400 from session creation in Claude Managed Agents (beta). Its cause is an `agent_with_overrides` object, the form of `agent` that changes settings for one session, in which `model` is `null`. Every session must have a model, so that field can't be cleared. This Python value triggers the error, and deleting the `model` entry fixes it by inheriting the agent's model:

```python
agent={"type": "agent_with_overrides", "id": agent.id, "model": None}
```